**Q: Once I've installed the privacy-legal plugin, the weekly policy sweep just runs by itself, doesn't it?**

It does not. The policy-monitor skill in anthropics/claude-for-legal is meant to run weekly, but scheduled execution requires a scheduled-tasks integration, and that integration is not bundled with the privacy-legal plugin.

The skill tells users to set up a recurring reminder in their own scheduler, which can be a calendar, a task manager or CI, to run this command each week:

```
/privacy-legal:policy-monitor
```

With no argument, the command runs sweep mode, which scans the outputs folder for files saved since the last sweep and looks for gaps between approved practices and the privacy policy.